Callum has just deleted and reinstalled a wrongly owned program on a Linux server that several developers reach from Claude Desktop. The new file looks right, but sessions that started earlier may still be running the old copy.

Replacing a file or folder under `/usr/libexec/claude-desktop-ssh`, where the remote server and Claude Code are preinstalled for SSH remote sessions, calls for three follow-up steps:

1. Repeat the check as an SSH user: the `stat` lines show the expected `root:root` owner and modes, and the checksums equal those kept from the download.
2. List what still runs from the folder.
3. As root, end each program whose line ends in `(deleted)`, for example with `kill`.

Ending such a program also ends the work that runs under it, so a developer's task on the old copy stops too. Callum leaves the other programs running.